A `tool_result` block returns a tool's output to the model, and in one case it is the sole kind of block that a reply may contain. When a Claude Opus 5.6 response on the Messages API calls server tools and client tools together, the reply must consist of `tool_result` blocks alone. Including anything else makes the request return a 400 error. Check migrated tool loops for this, because Claude Opus 5.6 makes such combined calls more often than Claude Opus 5.5.